Material for a research synthesis can arrive as pasted notes, transcripts, survey responses or feedback, and as uploaded files. Connected tools add more. A knowledge base supplies research documents, interview notes and survey results; a user feedback tool supplies support tickets, feature requests and bug reports; product analytics supplies usage data, funnel metrics and behavioral data; meeting transcription supplies interview recordings, meeting summaries and discussion notes. Each tool is used only if it is connected, and any mix of these inputs works for synthesize-research, a skill in the product-management plugin of anthropics/knowledge-work-plugins.